Every order at a commercial print shop touches two systems. A staff member queues the job in layout software installed on a PC, then books a pickup on a courier's website. The shop's developer wants to automate both steps and has been stitching together keyboard macros.

Claude Opus 4.8 covers each half with its own tool:

- **The desktop software** calls for computer use, in which the model operates the computer's interface. Claude Opus 4.8 supports it in two forms, the `computer_toolset_20260801` toolset and the `computer_20251124` tool version.
- **The courier booking** happens entirely inside webpages, which is what the browser use tool is for. Its identifier is `browser_toolset_20260801`, and Claude Opus 4.8 supports it as well.

The developer picks one of the two computer use options for queuing print jobs and gives the pickup booking to the browser use tool.